A user writes to Dmitri's Model Context Protocol (MCP) server directory to complain that a listing still appears as normal although it was taken down upstream. Dmitri's hourly job inserts servers it hasn't seen and skips anything already stored.

The takedown reached him, but his code ignored it. When an aggregator (a downstream consumer of the MCP Registry, which is in preview) fetches changes from `GET /v0.1/servers` with the `updated_since` parameter, those incremental results include deleted servers:

```bash
curl "https://registry.modelcontextprotocol.io/v0.1/servers?updated_since=2025-10-23T00:00:00.000Z"
```

An aggregator should apply these status changes to its local copy as well. Dmitri rewrites the job so that a record matching a stored server name and version has its `status` refreshed. A server now marked `"deleted"` in the registry gets the same mark in his database.